**`compact-2026-01-12` (Claude API beta, C#)**

`compact-2026-01-12` is the value placed in `Betas` to use compaction, a beta context-management feature of the Claude API. In the Anthropic C# SDK it is paired with a `BetaContextManagementConfig` whose `Edits` list holds a `BetaCompact20260112Edit`. Both settings belong on the `MessageCreateParams` from `Anthropic.Models.Beta.Messages`, a type with no `Beta` prefix, and the request is sent through `client.Beta.Messages.Create`.

```csharp
using Anthropic.Models.Beta.Messages;

var betaParams = new MessageCreateParams
{
    Model = "claude-opus-5-6",
    MaxTokens = 16000,
    Betas = ["compact-2026-01-12"],
    ContextManagement = new BetaContextManagementConfig
    {
        Edits = [new BetaCompact20260112Edit()],
    },
    Messages = messages,
};
BetaMessage resp = await client.Beta.Messages.Create(betaParams);
```